**Which Haiku version works on Google managed and both Foundry hosts?**

A team deploys one service to Claude Models on Google Cloud (Google managed) and to both Microsoft Foundry options, hosted on Anthropic and hosted on Azure. It wants a Haiku model with adaptive thinking, so that Claude can skip reasoning on routine requests and think through hard ones. There is a single candidate, because only one Haiku version is listed for the feature. That version, offered via the Messages API on all three platforms, is Claude Haiku 5.5.